**Besides `issuer_url` itself, where else might our old `http://` issuer address be hiding? We're upgrading self-hosted Claude Managed Agents from 0.17.0.**

Look in your other services for any rule that matches the issuer's URL, and add the HTTPS URL to each one. Deny rules matter most: a deny rule that you miss stops applying, and it does so silently. There are four places to check:

* The rules and grants in your own authorization service
* Rules on the `actor_iss` claim of agent tokens
* Rules on headers filled with `from: creator_issuer`
* Rules on `principal.issuer` in callback requests for short-lived tokens

Make these additions before you switch the provider's `iss` claim and the server's `issuer_url` to HTTPS.